The `managed-agents-onboard` subcommand of `/claude-api` launches an interview that sets up Claude Managed Agents, Anthropic's hosted agent product.

```
/claude-api managed-agents-onboard
```

It opens with a single open prompt asking what the agent should do and what kicks it off. From the answer it proposes an agent config, moves on to the environment the agent runs in, and ends with a live test session. A URL or a quickstart name placed after the subcommand changes the onboarding path.